On a vineyard, an agent proposes irrigation changes through a valve function that lives in the grower's own backend. The grower taps "Approve", yet no valve opens and the agent seems stuck.

That function is a custom tool, and in Claude Managed Agents (beta) your application runs custom tools itself. A `user.tool_confirmation` event, which answers a call that waits for approval, does not execute the function. After an `"allow"`, the backend still has to open the valve and send the custom tool result back. Allowed tools of other kinds, such as `bash` in the agent toolset, simply run.

A `"deny"` works differently: the tool does not run, and the agent receives a tool result saying that the call was rejected, including the `deny_message` text, for example "Rain is forecast tonight." The session continues once every blocking call is resolved, so a second unanswered call also keeps it waiting.